The `headers` map of a Claude API telemetry destination (beta), which lists request headers sent with each delivery to an OpenTelemetry collector, holds at most 20 entries. A name can be up to 128 characters, and two names cannot differ only in case. A value must be printable ASCII, no longer than 4,096 characters, with no space at its start or end. Names and values combined are limited to 16,384 bytes.